Rosa leads a small team moving a warehouse system to newer technology with Claude Code. The chat transcript scrolls past quickly, and she keeps losing track of which parts are finished and what to type next.

The code-modernization plugin for Claude Code, kept in the GitHub repository anthropics/claude-plugins-official, can draw a live progress pane beside the transcript while its commands run. The pane works for a system in any language. It shows Rosa four things: a map of the code, the steps already done, each module with how far it has come, and the next command to run. The pane is early access and depends on Claude Code's function hooks, which are off by default, so she starts Claude Code with the flag that turns them on:

```sh
CLAUDE_CODE_ENABLE_FUNCTION_HOOKS=1 claude
```